The `Thinking` property of `MessageCreateParams` in the Anthropic C# SDK can be omitted, and the result depends on the model. Claude Opus 5 has thinking on by default, so leaving the property out runs adaptive thinking, the mode in which the model decides when and how much to think. Sending `ThinkingConfigAdaptive` has the same effect. On Claude Opus 4.8 and Opus 4.7, the same omission means no thinking.